**We launch `claude` on our self-hosted runners from a wrapper script that starts with a clean environment. Does that clash with the Agent Proxy?**

It does. Behind Claude Code's self-hosted Agent Proxy (public beta), every wrapper script or lifecycle hook that starts `claude` has to hand on the environment variables it receives from the runner. If the script drops them, that runner's sessions can connect directly, going around the proxy, and nothing reports an error.

Change the wrapper to keep the runner's variables. While you're editing it, confirm that the `claude` it calls is v2.1.352 or later, since a build without Agent Proxy support ignores the proxy address just as silently.